**Learning by doing for life scientists new to AI**

A life scientist who has never used AI can start learning in sessions that last between 2 and 7 minutes. Most of those sessions consist of practical exercises done directly in Claude. It makes no difference whether the person's work is clinical, computational or at the bench, because all three kinds of working scientist are covered. This format belongs to AI Fluency for Scientists, a beta course on Claude Academy that asks for no AI background.